For a bootcamp lesson, Amara wants a realistic mock of what a Model Context Protocol (MCP) server returns when asked for its tools. The stub she wrote from memory holds only names.

The MCP 2026-07-28 schema's example `ListToolsResult`, the result of `tools/list`, gives her a full model:

```json
{
  "resultType": "complete",
  "tools": [
    {
      "name": "get_weather",
      "title": "Weather Information Provider",
      "description": "Get current weather information for a location",
      "inputSchema": {
        "type": "object",
        "properties": {
          "location": {
            "type": "string",
            "description": "City name or zip code"
          }
        },
        "required": ["location"]
      },
      "icons": [
        {
          "src": "https://example.com/weather-icon.png",
          "mimeType": "image/png",
          "sizes": ["48x48"]
        }
      ]
    }
  ],
  "nextCursor": "next-page-cursor",
  "ttlMs": 300000,
  "cacheScope": "public"
}
```

It lists one tool, `get_weather`, which requires a `location` string. The pagination token `nextCursor` shows that more results may be available. The cache hints say that a client SHOULD consider the list fresh for five minutes and that it MAY be served across authorization contexts.